**Decision guide: Claude API betas for conversations that run long**

Long Messages API conversations raise distinct problems, and the Claude API has a separate beta for each of the ones below.

**The history needs to shrink.** Use on-demand compaction with the `compact-2026-09-04` beta header. You send the top-level `compaction` parameter, and the API replies with a signed `compaction` block that summarizes the messages in that request. From then on, the block goes first and replaces those messages. The timing is yours to pick, the compaction request can run in the background, and recent turns can follow the summary verbatim. On models with preserved thinking, the thinking inside those retained turns can remain valid.

**A tool has to appear or change partway through.** Use the `inline-tools-2026-09-15` beta header. A mid-conversation system message can then hold a `tool_addition` block with the whole definition, written as `tool: {"type": "tool_definition", "definition": {...}}`. That route adds a tool, alters its schema, or upgrades a server tool's version while `tools` stays untouched and the prompt cache stays valid. Adding and removing tools by reference falls under the same header.

**The new tools come from an MCP server.** Send the MCP connector's `mcp-client-2026-09-15` beta header together with `inline-tools-2026-09-15`, and the definition can be an MCP toolset. Each server's fetched tool list comes back in an `mcp_tool_listing` block, and returning that block pins the list.

**You suspect your code edits earlier content.** With the `thinking-binding-controls-2026-08-01` beta header, log the `thinking_mismatch_allowed` entries in `input_transformations`. Each identifies a thinking block that failed the prefix check yet reached the model unchanged because the check wasn't enforced. They help you locate edits to `system`, `tools`, or earlier messages before you enforce the check with `prefix_mismatch_behavior`.